A provider error or an exceeded token limit can stop a security scan in Claude Desktop on third-party (3P) from reaching a verdict, which leaves the user's saved skill or plugin version unusable. There are two ways forward. The page of the skill or plugin has a **Retry** button to click once the cause is fixed. From Claude Desktop 20.12914.0, opening the list of skills or plugins also makes the app rescan, after a wait that starts at 10 minutes and grows to a day. Skill scanning calls this result **Not reviewed**.